**I remember GitLab saying nearly everyone liked Claude. Was it really 98%?**

Yes, with two conditions attached. The 98% figure comes from GitLab's initial pilot program with Claude for Work, and it applies to the GitLab team members who were surveyed, not necessarily every employee. Among those surveyed, 98% reported being either satisfied or very satisfied with Claude for Work. Anthropic's GitLab case study on Claude Enterprise puts this number at the top as "98% satisfaction" reported by GitLab team members, and lists it first among the gains GitLab saw from bringing Claude into key workflows during the pilot.